A proof checker that has no tools and can only reason still needs concrete tests to apply to a candidate proof. Anthropic's math-olympiad plugin, published in the claude-plugins-official repository on GitHub, supplies such tests as a list of mental checks. The list claims to target the particular failure modes that self-verification overlooks. It is kept in the skill's reference file `verifier_patterns.md`, titled "Verifier Patterns — Olympiad Subset".